Waiting for a whole model request to finish before any words appear is the default experience on a Claude Managed Agents session event stream, because reply text travels in buffered `agent.message` events sent at completion. An application that wants the answer to grow on screen during generation can ask for previews. The stream then adds two kinds of event, one announcing the coming message and one carrying pieces of its text. These are `event_start` and `event_delta`, and the beta feature that provides them is called event deltas.